**Q: We're an MSP with a lot of client tenants. Does the LogMeIn Resolve connector for Claude make me check each tenant separately to see device health or installed versions?**

According to its listing in the Claude marketplace, it does not. The connector is described as showing device health, alerts and inventory across every account and tenant you manage at once, instead of having you click through them one by one. The listing also says it answers hardware and software inventory questions on the spot: what is deployed, where, and on which version, across every device you manage. For a managed service provider (MSP), that means asking one plain-language question about the fleet in Claude. The connector stays within the signed-in technician's existing Resolve permissions.